Telemetry filters that look for desktop Code tab sessions under `claude-code` have to be revised as of Claude Code 2.1.332. There are two ways to handle it: update the filters, or set `OTEL_SERVICE_NAME` so that the earlier name stays in use. The cause is a new default for the OpenTelemetry `service.name` of those desktop sessions, which became `claude-code-desktop` in that release.